**When a subagent can't use MCP tasks**

A Claude Code subagent that can't use MCP tasks, or a session outside the interactive terminal that can't use them, may be running without flags from Anthropic. Other signs point the same way: `claude mcp add --web` won't run, MCP events are missing, and a local session can't send files to a connector with file transfers. Skills served by MCP servers are absent unless an administrator enabled them on a cloud provider and the version is v2.1.347 or later. The shared cause is feature-flag fetching being off.